Back from a long leave, Felix, a game developer, wants to jot down a project convention so that Claude Code will remember it. He types the single-character shortcut he used before, and it no longer saves a note.

The explanation is in version 2.0.70 of Claude Code, Anthropic's agentic coding tool for the terminal. That release removed the # shortcut for quick memory entry. The replacement is to tell Claude to edit your CLAUDE.md file. Felix can simply write a request such as "add to my CLAUDE.md that level files use lowercase names."

A different kind of memory also changed in 2.0.70: the release improved memory usage by 3x for large conversations. That figure is stated for large conversations, the kind Felix ends up with during a full day of debugging.